A robotics company hosts its own machines for Claude's sessions, and one group of machines is meant only for the firmware team. A developer wants the firmware Slack channel to run there and goes looking for a way to script the move.

Claude Tag calls such a group a restricted pool: a self-hosted runner pool that only some members may use. Where sessions run is set by `environment_id`, shown as **Environment** in claude.ai, and a runner pool's ID starts with `ccpool_`.

The move isn't a job for the Claude Tag API, which is in beta and available to Claude Enterprise organizations only. An organization owner moves a channel or workspace onto a restricted pool, or off one, in claude.ai. Owners find these settings at **Organization settings > Claude Tag**. The developer's step is to ask an owner to make the change for the firmware channel.